**How workload authorization grants work on a self-hosted server**

In self-hosted Claude Managed Agents, workload authorization grants were added in beta on December 9, 2026, as one piece of agent identity. They allowed your server to get an OAuth access token for each agent. That token took the place of one you would otherwise supply. Holding it, an agent could call MCP servers that an authorization server protects.